**Tool loop with thinking on. What exactly goes back in `messages` with the tool results?**

Claude's entire previous response goes back, thinking blocks included. In the Claude Messages API those blocks are required whenever you return tool results. In ordinary multi-turn chat you send them too, because that is how Claude keeps its earlier reasoning.

Pass every block exactly as you received it, including ones whose `thinking` text is an empty string. An empty block still holds a signature, which is an encrypted copy of the full thinking that Claude can pick up in a later turn. In Python, where `first` is the result of `client.messages.create`, append the whole content list:

```python
messages.append({"role": "assistant", "content": first.content})
```